**Two-run scores in the tau2-bench retail searches**

Two-run scores misled in both of Anthropic's tau2-bench retail searches with `hillclimb`, the Claude API skill's configuration search. In each search, a prompt edit for Claude Sonnet 5 reached 79.8% over two runs on the 57 held-out tasks. Three fresh runs then gave 74.3% for the first search's edit and 73.7% for the second's. The noise was large enough to explain such swings: identical runs of one starting configuration differed by as many as 5 tasks.